**Stating provenance inside a tool result**

Provenance here means a statement of where third-party text originated, added by the application's code to the `tool_result` that carries the text. Applications using async tools on the Claude Messages API, which deliver slow results later in the conversation, should include one. A Python example with the application's own wording:

```python
labeled = "Body of an email from an outside sender:\n" + email_body
```

The statement makes prompt injection less likely to succeed, though the risk remains.